After a Claude Messages API call succeeds, an application still has to decide whether the output is ready to use, whether the conversation should continue, whether to retry, or whether another model should take over as a fallback. Error handling can't answer that, because errors only signal failures in processing a request. The information comes from `stop_reason`, a field that the API includes in each successful response to explain why Claude ended its generation.